`kms:ListKeys` is optional for the IAM principal that sets up a customer-managed encryption key (CMEK) on Claude Platform on AWS. Paired with `kms:DescribeKey`, it lets you pick the key from a list, a step you can skip. The KMS permissions you can't skip are the ones for attaching the key to a workspace: `kms:DescribeKey`, `kms:Encrypt`, and `kms:Decrypt`, granted on that key.